**Don't I need to write XCTest cases before Claude Code can exercise my app in the iOS Simulator?**

No XCTest is required. Computer use in the Claude Code CLI on macOS lets Claude drive the iOS Simulator through its graphical interface. With `computer-use` enabled in `/mcp`, describe the flow in plain language:

```text
Open the iOS Simulator, launch the app, tap through the onboarding
screens, and tell me if any screen takes more than a second to load.
```

The request covers starting the app, stepping through onboarding, and reporting slow screens. Where you send it matters: in the Desktop app, the same prompt makes Claude open the iOS Simulator pane.